**Why moving to your own environment leaves web access unchanged**

A team that switches its agents to a self-hosted environment might expect web searching and page fetching to follow that environment's rules. In Claude Managed Agents (beta header `managed-agents-2026-04-01`) they do not, because those calls are executed on Anthropic's servers rather than inside the sandbox. The same holds for `unrestricted` networking, which imposes nothing on them. Only a cloud environment configured with `limited` networking constrains `web_search` and `web_fetch`, and the mechanism is its `allowed_hosts` list.